**`GET /v1/organizations/external_storage/{external_storage_id}`**

This Admin API request returns a customer-owned storage bucket, which the Admin API calls External Storage. It is the follow-up to an `external_storage.failed` or `external_storage.recovered` event from organization webhooks, a beta feature of the Claude API. Return a `2xx` status for the delivery first, then send the request with the event's `data.id` as the ID. Authenticate with an Admin API key or an `org:admin` token, and include the beta header shown here.

```http
GET /v1/organizations/external_storage/estrg_01SDCCSbTxrXDpWc1phhtcfK
anthropic-beta: efs-2026-10-01
```